**`NewToolRunner` wants `[]anthropic.BetaTool`, but my MCP library returns its own tool type. What bridges them?**

`mcp.NewBetaTool` does, from the Claude API Go SDK's package `github.com/anthropics/anthropic-sdk-go/v2/mcp`. Range over the tools of your open MCP (Model Context Protocol) session, convert each one, and give the slice to the beta tool runner:

```go
var tools []anthropic.BetaTool
for mcpTool, err := range session.Tools(ctx, nil) {
    if err != nil { log.Fatal(err) }
    tool, err := mcp.NewBetaTool(mcpTool, session)
    if err != nil { log.Fatal(err) }
    tools = append(tools, tool)
}
runner := client.Beta.Messages.NewToolRunner(tools, anthropic.BetaToolRunnerParams{BetaMessageNewParams: params, MaxIterations: 5})
```

Here `params` is your `anthropic.BetaMessageNewParams`, carrying the model, token limit and messages. The conversion takes the `session` as its second argument, and that session has to remain open until the runner is done.